**How does `ant` know which server to talk to?**

*I want `ant beta:agents list` to show the agents on our self-hosted Claude Managed Agents server. What do I configure?*

Two environment variables control it, and the official SDK reads the same pair as the `ant` CLI:

- `ANTHROPIC_BASE_URL` holds your server's address.
- `ANTHROPIC_API_KEY` holds the server API key, which replaces a Claude API key.

Set both in a terminal that you keep for this server. From then on, every `ant` command in that terminal reaches your server:

```bash
ant beta:agents list
```

Keep Claude Code and `docker compose` out of that terminal. Both read the same two variables, so run them in a different one.